After a PDF or plain text file has been uploaded with the Files API, the upload's returned `id` is what identifies it in later requests. To have Claude cite that file, pass the `id` as `file_id` in a Messages API `document` block and turn citations on. The block looks the same for both file kinds, because both use a `source` whose type is `file`. As a Python dictionary:

```python
{
    "type": "document",
    "source": {"type": "file", "file_id": file_id},  # id returned by the upload
    "title": "Document Title",
    "citations": {"enabled": True},
}
```